**Questions developers ask before cutting a Claude API bill**

*Where should the work begin?*
Begin with the levers that lower the bill and leave output quality untouched, called free wins. The other kind, tradeoffs, give up intelligence to save money. The sequence matters: free wins come first and tradeoffs come last.

*Is prompt caching something to try for a while and then reconsider?*
No. Caching is a free win, it is among the first levers applied, and it stays on permanently.

*We already ran `prompt-audit` from the claude-api skill. Are we finished?*
Not if the goal is overall spend. The `prompt-audit` subcommand looks only at the prompt surface, meaning prompts, skills and tool descriptions. The `cost-optimize` subcommand is the whole-project cost pass, and it treats that audit as just one sub-lever of input-token hygiene, the work of cleaning up what is sent to the model.

*Our users complain about waiting, and the bill is acceptable. Does `cost-optimize` help?*
Use the sibling workflow, `latency-optimize`, which exists for applications where response time is the constraint and spend is not.

*Can we shrink long conversations by deleting old history on the client?*
Check Anthropic's Preserved thinking page before editing anything, because that page decides which edits to conversation history are valid. The client-side prune recipes in Anthropic's cost guide and in the cookbook do not take it into account, so finding a recipe there does not establish that the edit is allowed.